**Q: I have a Claude Code plugin but zero tests. How do I start an eval suite, and which folder should I be in?**

Run `claude plugin eval init`, which creates an eval suite for the plugin in the current directory. It requires Claude Code v2.1.269 or later.

```bash
claude plugin eval init [name] [options]
```

Start from the plugin's root folder, the directory that holds `.claude-plugin/plugin.json` or the skill's `SKILL.md`. The cases go into the directory named by `experimental.evals` in the manifest, or into `evals` if that isn't set. To scaffold the suite elsewhere on purpose, pass `--eval-dir <dir>`, which names a directory below the current one to write the cases into.